The claude-api skill, which captures details that make Claude API code work well, stays current as Anthropic's SDKs (software development kits) change, according to Anthropic. The company states the effect this way: "When a new model is released or the API gains a feature, Claude already knows." New model releases and new API features are thus covered by the skill as they arrive.